**Handoff note: Claude latency sweep, paused between passes**

Noor, here is the state of the measured latency search on our Claude API classification workload, with the reasoning behind the choices that may look odd. A configuration means one model at one effort level with one thinking setting.

**Larger models are in a speed search on purpose.** The three settings are a single space, and a bigger model at low effort may win on both axes over a smaller one at high effort, or lose to it. The sweep goes above and below our current model. Other levers are untouched.

**Some rows were put off.** The quick first pass uses the subset fixed in our decision rules: stratified, big enough for our percentile, hardest tasks retained. It couldn't hold everything, so I deferred the rows whose measured cost and seconds per task were highest. List price played no part, and each model still has its default-settings row, so none is missing entirely.

**Fast mode has rows.** Paired with a smaller model, it could keep total cost per task inside our limit, which makes it a fourth axis. It would also qualify if the limit admitted it outright or if the owner had asked what it buys. Without a promising pairing, it would have been listed as "not tried: above your cost limit", priced from the Fast Mode documentation.

**Your next step.** Run the full eval on the rows still in, then carry forward:

1. the best configuration within the cost limit;
2. the best at no more than today's cost, if that is a different one;
3. every configuration tied with either.

Please don't reduce that list to one winner.